An events agency wins and loses bookings every week. Tomasz, its account director, has to set up work for a new conference, revise another whose scope changed, discard a cancelled gala, and occasionally bring back something discarded too soon. All of it lives in Zoho Projects, and he wonders whether Claude can cover that whole cycle.

The Zoho Projects plugin for Claude manages projects with six MCP tools, which are named operations on Zoho Projects data. For looking things up, there are `getAllProjects` and `getProjectDetails`. The new conference corresponds to `createProject`, and the revised one to `updateProject`. The cancelled gala matches `trashProject`, and if the client rebooks, the plugin also has `restoreProject`.

Projects are the only object among the plugin's 24 tools with trash and restore tools. Tomasz adds the plugin with "Add to Claude" on its Claude marketplace page.